Four levels of outbound calling settings can be read in Zoom Phone: account, site, common area and user. Each level has one API for countries and regions, for example Get site level outbound calling countries and regions, and one for exception rules, for example List user level outbound calling exception rules. These eight, together with the APIs for account, group and user policy details, appear under the OAuth scope `phone:read:admin` in the partner-built Zoom plugin's Classic OAuth Scopes reference in anthropics/knowledge-work-plugins.